**Troubleshooting: a Claude Code hook fires at a moment you did not expect**

*Symptom: an end-of-turn handler is attached to `Stop`, but turns that end badly are not recorded.*
Claude Code has three events for the end of a turn. `Stop` covers Claude finishing its response. `StopFailure` covers a turn that ends because of an API error. `Interrupt` covers an interrupt that ends the main conversation's turn. Attach handlers to all three to see each kind of ending.

*Symptom: `UserPromptSubmit` fired although nobody typed anything.*
This is expected. The event fires on prompt submission, before Claude processes the prompt, and it fires as well on turns that Claude Code starts on its own.

*Symptom: a handler runs far more often, or far less often, than planned.*
Check the event's cadence. `SessionStart` and `SessionEnd` are per-session events. `UserPromptSubmit`, `Stop`, `StopFailure`, and `Interrupt` are per-turn events. `PreToolUse` and `PostToolUse` fire on every tool call in the agentic loop.

*Symptom: an `EndConversation` call never reached the tool hooks.*
Those calls skip both `PreToolUse` and `PostToolUse`.

*Symptom: a handler meant for finished responses runs while text is still appearing.*
It is probably attached to `MessageDisplay`, a display-only event that runs while assistant message text streams. Move it to `Stop`. The `Notification` event is different again: it fires when Claude Code sends a notification.